A restaurant owner has just added the Wander.md plugin to Claude to keep recipes and supplier notes in Wander. He has never used it and has basic questions: what can this connection see, what happens if he has nothing set up yet, and can a change be taken back?

The plugin includes a component for this moment, wander-onboarding. Its Claude marketplace listing says that it starts a person on Wander and is meant for when the person first asks about Wander. It lists the vaults the connection can see; a vault is where the companion component wander-notes keeps images and files. When there is no vault, wander-onboarding offers a new one. It also says how writes and undo work, which addresses his question about saving changes and reversing them.